Gather the list of every host, port, and private certificate authority (CA) that your sessions call, along with the address range of your runners and the network from which you connect. Decide on an address and port for the proxy too. Then provide a Linux VM, kept apart from the runners, on either an x86-64 CPU or a 64-bit Arm CPU. These are the machine and values required for a VM installation of the self-hosted Agent Proxy in Claude Code, currently in public beta. Kubernetes uses separate pod steps.